A help-desk bot on the Claude API pastes a long, rarely relevant policy handbook into every request. Its developer lists possible savings, adds them up, and gets a total larger than the monthly bill.

The error is double counting. Prompt caching would reprice the handbook's tokens at the model's cache-read rate, while input-token hygiene would delete them. Both savings ceilings (the most each change could save) claim the same tokens, so they are mutually exclusive. The fix has three steps:

1. Compute each ceiling unconditionally, as though no other change existed.
2. Rank the changes by those ceilings.
3. Deflate each ceiling for its overlap with the changes ranked above it.

If deleting the handbook ranks higher, the caching ceiling loses the handbook's tokens and keeps only the other shared input. Deflated this way, the shortlist can never sum past the bill.